**So here's my worry: I put my own HTTP service in the middle of our Claude support chat, and now I fear I've lost the live, interactive feel. Can my service stream too?**

Yes. Your service can use Server-Sent Events (SSE), which allow real-time streaming of responses from the server to the client. Here the server is your HTTP service, for example a Flask or FastAPI wrapper around the chatbot code, and the client is the customer-facing web interface. SSE provides a smooth, interactive experience when working with LLMs such as Claude. It is one of the characteristics your service could have, alongside caching and context retention. The front end still has to handle incoming chunks of text and display each one as it arrives.